On Claude Code v2.1.348 or later, a user may be told that auto mode's safety checking is changing on a given date. The notice is worded either `Starting <date>, auto mode will require server-side safety checks` or `Auto mode's built-in safety check ends by <date>`. To follow up on whichever one appears, look up server-side classifier review, the topic that both messages relate to.